The Browser Automation Demo, kept in the browser-use-demo directory of Anthropic's claude-quickstarts repository, is a reference implementation of browser automation with Claude. Its README states under Attribution that the software includes components from Microsoft Playwright. For the details of that attribution, the README directs readers to the demo's NOTICE file.